**Q: I'm reading through a diff review playground's HTML. Where does the prompt get the file name and line number for each comment?**

They come from the line's own HTML element. The playground skill's diff review template (playground plugin, anthropics/claude-plugins-official) stores metadata for prompt generation on each diff line element as four data attributes: `data-line-id`, `data-file`, `data-line-num` and `data-content`. The template's example of an added line looks like this:

```html
<div class="diff-line addition"
     data-line-id="0-1-5"
     data-file="src/utils/handler.py"
     data-line-num="45"
     data-content="subagent_id = tracker.register()">
```

The template's prompt-building function, `updatePromptOutput()`, finds a commented line's element by its `data-line-id`, then reads the file, line number and content through `lineEl.dataset.file`, `lineEl.dataset.lineNum` and `lineEl.dataset.content`.